**Our LLM gateway exposes the model under its own alias. What does Claude Code use as the compaction point for a name like that?**

If Claude Code doesn't recognize the model ID, as with a gateway alias such as `my-gateway-opus`, and you haven't set an auto-compact window, it compacts the conversation at the context window it assumes for that ID. A warning names the assumed size:

```text
⚠ Model "my-gateway-opus" isn't recognized · context assumed to be 1m tokens · ...
```

When the warning names the model's real context window, there is nothing to correct. Otherwise, give Claude Code the real window. For a gateway's name for a model Claude Code knows, one way is a `modelOverrides` entry that maps the Anthropic model ID to yours, such as `"claude-opus-4-8": "my-gateway-opus"`.